**Is there anything in the Playground plugin for studying a topic, or is it all design and data tooling?**

There is a template for that. Anthropic's Playground plugin includes `concept-map`, which its README describes as being for learning and exploration. Three uses are listed with it: concept maps, knowledge gaps and scope mapping. It sits beside three other templates in the playground skill, namely `design-playground`, `data-explorer` and `document-critique`, and it is the one of the four described in terms of learning. As with every playground from the plugin, the output is a self-contained HTML file with interactive controls, a live preview and a prompt output whose text the user copies back into Claude.